**The standing role message for Claude Tag triage**

The standing role is the first of two setup messages for Claude Tag triage in a Slack request channel. If Claude isn't in the channel yet, add it with `/invite @Claude`. Then paste a message like this:

```text
@Claude remember for this channel: when someone tags you on a request, check whether it duplicates something already reported, answer it directly if the answer exists, and otherwise route it to the right owner with a one-line summary. Track recurring themes.
```

Once the role is set, tagged requests are checked for duplicates, answered where an answer exists, and otherwise routed to an owner.